reach-out, a skill in the Bondery plugin for Claude, shows the user who to contact this week. Its output comes as two separate lists, one for overdue keep-in-touch contacts and one for upcoming important-date reminders. The skill is read only. It matches one of Bondery's stated purposes as a personal relationship manager, knowing who to reach out to.